Halfway through adding texted sign-in codes to her Claude account, Ingrid, a retired teacher, is staring at an empty code box. She clicked "Text me a code" a while ago, and her phone has stayed silent. She is tempted to close the tab and start from scratch.

There is a simpler fix within the setup of two-step verification by text message, which happens at claude.ai in a web browser under Settings > Account. The phone number she entered is displayed above the code box, so Ingrid's first move is to read it carefully. If it is wrong, she clicks "Use a different number" and types it again. The number must be a mobile number from a supported location that receives texts, not a landline or calling-app number. Once the six-digit code arrives, she enters it and clicks "Confirm."